Noor has built her agent twice, once with traditional tool calling and once letting Claude call tools from code it writes. She wants a side-by-side result to show her team.

The second style is Programmatic Tool Calling (PTC) in the Claude API. The Claude Cookbook tutorial of November 24, 2025 (Python, `claude-sonnet-4-6`) tabulated API calls, total tokens and elapsed time for both approaches in a pandas DataFrame. The variables hold each run's measurements, with "ptc" marking the PTC run:

```python
import pandas as pd

comparison_data = {
    "Metric": [
        "API Calls",
        "Total Tokens",
        "Elapsed Time (s)",
        "Token Reduction",
        "Time Reduction",
    ],
    "Traditional": [
        api_count_without_ptc,
        f"{total_tokens:,}",
        f"{elapsed_time:.2f}",
        "-",
        "-",
    ],
    "PTC": [
        api_count_with_ptc,
        f"{total_tokens_ptc:,}",
        f"{elapsed_time_ptc:.2f}",
        f"{((total_tokens - total_tokens_ptc) / total_tokens * 100):.1f}%",
        f"{((elapsed_time - elapsed_time_ptc) / elapsed_time * 100):.1f}%",
    ],
}
df = pd.DataFrame(comparison_data)
print(df.to_string(index=False))
```

Each reduction is the difference between the runs divided by the traditional value, times 100. Noor can fill in her own measurements.